Encryption and decryption with your bucket's key have to travel through Amazon S3 in the bucket's region. A role created for customer-owned storage under Enterprise Frontier Safeguards (beta) can't perform them with its own call to AWS KMS, and its KMS permissions reach only the key that the setup file creates for the bucket. The routing rule is a condition placed on `kms:GenerateDataKey` and `kms:Decrypt`, named `kms:ViaService`.